**Typical uses for Claude's Bio Research plugin?**

The marketplace listing for the Bio Research plugin names five common workflows:

- Literature review
- Single-cell analysis
- Sequencing pipelines
- Drug discovery research
- Clinical trial design

The plugin has capabilities that line up with each one. It searches PubMed and preprint servers and accesses journal articles. It runs automated quality control on single-cell RNA-seq data and uses scvi-tools for batch correction and cell type annotation. It launches nf-core pipelines for RNA-seq, variant calling and ATAC-seq. It also explores drug target databases, browses clinical trial registries and, according to the listing, generates FDA/NIH-compliant clinical trial protocols.